`voyage-4-nano` ships as open weights under the Apache 2.0 license. You download this Voyage AI text embedding model from Hugging Face, at `huggingface.co/voyageai/voyage-4-nano`, and run it yourself. It is not available through the Atlas Embedding and Reranking API, so it cannot be called there. Running it is one way to produce embeddings (numerical representations of text) for a Claude application, given that Anthropic has no embedding model.